**Output shows up during the pause**

While Claude is paused on `wait`, a slow custom tool produces output, final or not. Build the next `user` message from two parts: that output as a late result for the tool's call, and a plain reply to the pause, which can never carry `"status": "running"`.

```json
{ "type": "tool_result", "tool_use_id": "toolu_02", "content": "A result arrived." }
```

The sentence is Anthropic's recommendation, and the Claude API accepts other wording. This block is the answer to the wait call in async tools, which need a model that supports them.